# Remote MCP servers in Claude Desktop on 3P: transport, address and sign-in

The Model Context Protocol (MCP) servers that an organization manages for Claude Desktop on 3P (third-party) are described by entries in the `managedMcpServers` key. A remote server's entry answers three questions.

**How does the app connect?** The required `transport` field decides. For a remote server it is `http`, labeled **Streamable HTTP** in the in-app configuration window, or `sse`, labeled **SSE (legacy)**. The field can also select a local command (stdio). A further option, policy-only, makes no connection and exists to set the tool policy of a plugin server.

**Where is the server?** Entries using `http` or `sse` must include `url`, the server's HTTPS endpoint. Enter the final address. The app follows a redirect only when it adds or removes a slash at the end.

**How do people sign in?** The `oauth` object configures OAuth in one of three ways: registering a client automatically, using the organization's own client ID, or using an Anthropic-hosted client identity.

Automatic registration, known as dynamic client registration (mode `dcr`), has the shortest form:

```json
{
  "name": "tracker",
  "transport": "http",
  "url": "https://mcp.example.com/mcp",
  "oauth": true
}
```

Writing `{"mode": "dcr"}` in place of `true` means the same thing, and that object accepts no other member. An administrator who wants automatic registration with particular scopes writes an object that sets any of `scope`, `appendOfflineAccess` and `additionalRedirectReferrerHosts`, and nothing else.